A developer on Linux who tests in a browser may want Claude Code's sandbox to stay on while Chromium runs. Chromium and tools like it cannot run unless they can create user namespaces. Claude Code lets sandboxed commands create them once `sandbox.allowNestedUserNamespaces` is `true`, so browser testing and the sandbox can be used together. According to Anthropic, enabling it means code from a sandboxed command can end up running outside the sandbox.